**Reported tokens that may carry no cost**

Hundreds of input tokens can be listed against a Claude model that refused a request, with no charge resulting from them. Declined attempts report their tokens in both situations, billed and unbilled, so the presence of numbers is no evidence of a bill. A decline with zero output, for instance, costs money only in the billed categories. These counts are found in `usage.iterations`, the per-attempt record in responses from server-side fallback, a beta feature of the Claude API.